SEP-1319 (created 2025-08-08, status Final) is a structural refactoring of the Model Context Protocol (MCP) specification. Its core change turns the payload of a request, for example the payload of `CallToolRequest`, into an independent definition, and the RPC method definition then refers to that model. The data payload is thereby decoupled from the remote procedure that transports it. The stated aim was a specification that is clearer, more modular and more maintainable.